Synchronous requests to `POST /v1/messages` remain possible after a ZDR-sensitive workspace on Claude Platform on AWS is locked down, where ZDR stands for Zero Data Retention. They succeed only if some separate Allow policy authorizes them. The lockdown itself consists of a Deny statement and so hands the principal nothing. What it removes is batch creation and file upload, through the IAM actions `CreateBatchInference` and `CreateFile`.